A maintainer of an open-source runtime doubts that a systems-level project could be rewritten in another language without months of broken behavior. He asks whether anyone has done it at real scale and what went wrong afterward.

Anthropic's July 16, 2026 article on code migrations describes such a case. Jarred Sumner, co-founder of Bun and Member of Technical Staff at Anthropic, used Claude Code to migrate Bun from Zig to Rust. The effort produced a million lines of code in less than two weeks. Before the merge, 100% of Bun's existing test suite was passing in CI. The result was not flawless: nineteen regressions surfaced after the merge, and Anthropic reported that all of them had been fixed. The Rust port was shipped inside Claude Code in June.